**Finding prompts, tests, CI code and measurements in pr-review-crew**

Tests that run offline, with no model call, are kept in the `tests/` folder of Anthropic's pr-review-crew quickstart. The prompt for each of its review agents is in `prompts/`, while the workflow and the code it runs on GitHub are under `ci/`. Anyone who wants the measured tables will find them held by `results/` and the script `tables.py`, which prints them when run as follows:

```bash
python tables.py
```